A count of 1,134,112 installs appeared on the Claude marketplace listing for a plugin whose stated job is UI/UX implementation, that is, putting user interface and user experience designs into working form. The listing calls it a frontend design skill. That plugin is Frontend Design, and its marketplace address is claude.com/marketplace/plugins/frontend-design.